**How to set up Claude Code on your own machine before you step away**

Three features let Claude Code work on your machine when you are not typing at it. They differ in what triggers the work: you on another device, an outside event, or a schedule.

**1. To steer the work yourself, turn on Remote Control.** With Remote Control, Claude runs on your machine in the CLI, Desktop, or VS Code, while you start or drive the session from elsewhere. Run either of these:

```
claude remote-control
```

```
/remote-control
```

Then open claude.ai/code or the Claude mobile app. This is the best option for guiding in-progress work from a second device.

**2. To use your phone, open the Claude app for iOS or Android.** The app is for starting and monitoring tasks when your computer is out of reach. Local sessions are available there through Remote Control, and the app also offers cloud sessions.

**3. To react to outside events, add a channel.** Channels push events into a session from a chat app such as Telegram or Discord, or from a server of your own. Install a channel plugin or build your own. Claude runs on your machine in the CLI for this feature. Typical events are CI failures and chat messages.

**4. To repeat a job, create a scheduled task.** Pick a frequency, and the schedule starts the work. Scheduled tasks suit recurring automation, such as a daily review. They run in the CLI or Desktop, and the cloud is a third place to run them.